**Required versus optional `type` fields in the Java beta packages**

Optional `type` fields hold on to their enums in v3 of the Claude Java SDK, and `BetaManagedAgentsBashToolConfigParams` is an example. A required field that allows one value is treated differently for API version `2026-10-21`: the builder supplies it, and it is stored as a `JsonValue`, as in `TextBlockParam`. Look for these mostly in `com.anthropic.models.beta`, under `sessions`, `agents`, `vaults`, `environments`, `deployments`, `deploymentruns`, `dreams`, `memorystores`, and `userprofiles`. One enum removed this way is `BetaManagedAgentsTextBlock.Type`, whose lone member was `TEXT`.